A drug discovery scientist received automatically labeled cells from a colleague and hesitates to trust them. He wants a quick check of how confident the labels are and a picture of where the shaky ones sit.

The scvi-tools skill in the bio-research plugin of Anthropic's knowledge-work-plugins repository evaluates scANVI label transfer predictions using the prediction score, each cell's highest prediction probability. Its evaluation step reports the mean score and counts cells scoring below 0.5 as low confidence. It then computes neighbors on the `X_scANVI` representation and draws a UMAP plot colored by predicted cell type and prediction score.

```python
print(f"Mean prediction confidence: {adata_query.obs['prediction_score'].mean():.3f}")

low_conf = adata_query.obs['prediction_score'] < 0.5
print(f"Low confidence cells: {low_conf.sum()} ({low_conf.mean()*100:.1f}%)")

sc.pp.neighbors(adata_query, use_rep="X_scANVI")
sc.tl.umap(adata_query)
sc.pl.umap(adata_query, color=['predicted_cell_type', 'prediction_score'])
```